**One of our reps is going out for a while. As an admin, can I pull her from rotation by asking Claude through the LeanData MCP?**

Yes. Taking a rep out of rotation is one of the admin actions in the LeanData MCP, the plugin that connects Claude to LeanData Orchestration and Scheduling. It belongs to a group of capabilities for managing who gets work. An admin can also add or remove pool members, give a rep their turn back, and change a rep's share, count or place. The plugin's Claude marketplace listing offers a matching example prompt: "Take Jordan out of rotation while she's on PTO next week."